A medical records specialist evaluating an agent on test data needs the words from a scanned referral letter, but the document came back with no text. In mcp-server-fhir, the experimental FHIR connector in the anthropics/healthcare repository, PDFs and images are recovered with an extra hop through `save_document_for_extraction(doc_ref_id)`.

The tool writes the binary attachment to a file in the temporary directory, with the server choosing the file and setting mode 0600. It returns the path for an external extractor, the healthcare plugin's `doc-extract` skill, which includes OCR. Because the tool lacks the `readOnlyHint` annotation, it prompts before running. Deleting the file afterward is the caller's job.

Any content type is accepted. An unknown type receives a temp-file extension that is either sniffed from the file's magic bytes or derived from the content subtype, and the extractor then decides what to do with it.